**Can I pull invites for two different roles in one call, or do I need a request per role?**

One call is enough. The `roles[]` query parameter of the Claude API's List Invites endpoint (`GET /v1/organizations/invites`) keeps the invites whose `role` equals one of the values you supply. It is repeatable, and the values are OR'ed together, so an invite is included when it matches any of them.

```bash
curl -g "https://api.anthropic.com/v1/organizations/invites?roles[]=admin&roles[]=developer" \
    -H 'anthropic-version: 2026-10-21' \
    -H "Authorization: Bearer $ANTHROPIC_API_KEY"
```

Watch which role names you send, because the accepted values depend on the organization type. The `admin` and `developer` values above are for Console and API organizations. Claude Enterprise organizations accept a different set of role names.